Who manages the offering determines the Go package for Claude Models on Google Cloud. Google managed means `vertex`. Anthropic managed means a separate client, currently in beta, that takes a workspace ID either as `WorkspaceID` on its config or from the environment:

```bash
export ANTHROPIC_GOOGLE_CLOUD_WORKSPACE_ID="your-workspace-id"
```

In the Anthropic Go SDK, that client lives in `github.com/anthropics/anthropic-sdk-go/v2/googlecloud`, and passing a context and a `googlecloud.ClientConfig` value to `googlecloud.NewClient(ctx, cfg)` creates it.